Three to five carefully written samples is the number to aim for when showing Claude what a good answer looks like. A developer generating changelog entries through the Claude API could include 3–5 finished entries in the prompt. On current Claude models, such as Claude Haiku 4.5 and Claude 4.6 and later, samples like these make output more accurate and more consistent, and they are one of the most dependable controls over tone, format and structure. The method is called few-shot or multishot prompting.